**A new transparency log key does not always replace the old one**

Replacement through rotation is one of two ways the signing keys of the beta Access Transparency transparency log can change. Anthropic can also keep the current key and place another next to it. A verifier watching the Compliance API for advance notice of such an addition will not find it in the key set, because an added key is listed once it has begun signing checkpoints. The place where it then appears is `log_keys` in the `GET /v1/compliance/transparency_log/keys` response.